# Postmortem: The Dashboard That Went Blank After a Move to Streaming

**Setup.** A research assistant on `claude-opus-5-6` uses two strategies from the Claude API's beta context editing feature, which clears older content server-side before the prompt reaches Claude. The Python SDK call looks like this:

```python
response = client.beta.messages.create(
    model="claude-opus-5-6",
    max_tokens=16000,
    messages=history,  # the full conversation
    tools=[{"type": "web_search_20250305", "name": "web_search", "max_uses": 5}],
    betas=["context-management-2025-06-27"],
    context_management={
        "edits": [
            {
                "type": "clear_thinking_20251015",
                "keep": {"type": "thinking_turns", "value": 2},
            },
            {
                "type": "clear_tool_uses_20250919",
                "keep": {"type": "tool_uses", "value": 5},
            },
        ]
    },
)
```

**What happened.** The team switched to streaming responses, and its chart of cleared tokens stopped updating.

**First suspicion: the edits array.** An engineer checked the configuration and found it valid. Each strategy has a separate object with its own `keep`, counted in assistant turns for thinking block clearing and in tool uses for tool result clearing. `clear_thinking_20251015` is listed ahead of `clear_tool_uses_20250919`, which is required whenever several strategies share a request.

**Cause.** The metrics code read `context_management` as a top-level field of the message object, where a non-streaming response places it alongside `content` and `usage`. A streaming response delivers that field in the final `message_delta` event, and the new handler never inspected that event.

**Fix.** The handler now reads `context_management.applied_edits` from the last `message_delta`. Thinking block clearing reports itself there with a count of thinking turns removed and a count of input tokens removed:

```json
{
  "type": "clear_thinking_20251015",
  "cleared_thinking_turns": 3,
  "cleared_input_tokens": 15000
}
```

The chart plots `cleared_input_tokens` for each entry, grouped by `type`.